A marketing director wants her team's Claude projects kept for years so that old campaigns stay at hand. Her company's regulated payments unit is required to delete content much sooner. The rollout lead, Priya, hopes to give each team its own deletion schedule.

Claude Enterprise does not split the schedule that way. Retention, which is how long conversation content is kept before deletion, is an organization-wide setting. When a regulated function needs a shorter window than the rest of the organization would like, the shorter window is what everyone gets. Priya's job is to name that trade-off to the affected teams so they are aware of it. She can also explain how the clock runs: from a chat's last message and from a project's last update, with the project's window applying to any chat kept inside a project.